Off-hours are the time to consider when a Team or Enterprise plan Owner wants to restrict desktop extensions in Claude Desktop with little disruption to existing users. Between switching the restriction on and adding each permitted extension, users may find their installed extensions turned off. Working while fewer people depend on them reduces the impact of configuring the desktop extension allowlist, the organization's list of permitted extensions.